**Travis Bryant and Claude Cowork: a sales leader's workload**

Travis Bryant, Head of US Mid-Market GTM (go-to-market) at Anthropic, described his working methods in the claude.com article "How an Anthropic sales leader uses Claude Cowork to run a 4,000-account book". His book of 4,000 accounts has two parts. Mid-market tech consists of tech companies that have outgrown the startup stage but are not yet large enterprises. Industries takes in everything else, from financial services and healthcare to retail and manufacturing.

Bryant sorts his job into three cadences. Every day he prepares for customer calls. Every week he rolls up a forecast for Anthropic's sales leadership. Every quarter he works on territories and prospect lists across all 4,000 accounts. In his words, "Each is a lot of work on its own and doing all three well used to be impossible." He now runs work from all three cadences through Claude Cowork.

He also tried Claude Code, but never became comfortable working in the terminal. By his account, Claude Cowork wraps the same engine in an interface that he can work in, and that gave him a way to hand off work and trust that it would get done.

The interface is also his explanation for why the tool stuck, and he names three features of it. Prompts read like English sentences. Outputs arrive in formats he already uses, namely docs, web pages and Salesforce updates. Finally, a human-in-the-loop pattern is built in, which means that Claude proposes and Bryant approves before anything ships.